During day-long Claude Code sessions, a technical writer named Bram edits his own skills as he goes. When a conversation gets compacted (replaced in part by a summary), he pastes in a reminder of which skills exist, just in case. He also wonders how much is sent again each time he refreshes them after changing a single one.

Two changes in Claude Code 2.1.304, released October 19, 2026, address both habits. Compaction was changed to send Claude the skill list again afterwards, so Bram's pasted reminder is unnecessary. The `/reload-skills` command was changed to send only skills that are new or have changed. After editing his style-guide skill, Bram types:

```
/reload-skills
```

Claude receives that changed skill, and the untouched ones are not sent again.